Chat, Voice, Web Search, and Research in Claude Enterprise are covered as Eligible Services under Anthropic's Business Associate Agreement (BAA). This holds for versions of the BAA accepted after December 2, 2025 (12/2/25). Coverage also requires that the organization's Primary Owner has activated HIPAA compliance in the HIPAA-ready Claude Enterprise organization settings under "Data and privacy" and accepted the BAA, since a standard Claude Enterprise plan includes no BAA coverage without that action.